A design system in Claude, in beta on Pro, Max, Ultra, Team and Enterprise plans, is read selectively when Claude builds decks, designs and prototypes. On each request Claude starts with the overview and then reads only the parts that the task needs. Which design system gets used depends on the organization's setup. With a default design system in place, Claude uses it without asking. When the organization has design systems but none is set as the default, Claude asks which one to use.